**Q: I'm new to this. Once Anthropic's market-researcher agent template is deployed, how do I tell it what to work on, and are there examples I can copy?**

You send it steering events, the messages that start and direct its work. The `market-researcher` managed-agent template in the anthropics/financial-services repository ships example events in `steering-examples.json`. The repository's cookbook overview gives this shape for the agent's event:

```
Primer: <sector or theme>, angle: <text>
```

The template's README suggests two ways to trigger runs. One is to kick off a run from a research-queue event. The other is to fan runs out across a coverage map. For either approach, `steering-examples.json` is where the template keeps its sample events.